**Settling an old argument with a teammate: Claude Instant 1.2 was the quicker model and Claude 3 Haiku traded speed for smarts, right?**

There was no such trade. According to a reference answer in the Claude Cookbook's retrieval augmented generation (RAG) guide, published July 2, 2024, Claude 3 Haiku was faster than Claude Instant 1.2, and it was also more performant and more intelligent. It had vision capabilities and more up-to-date training data as well.

Your belief matches an error from the guide's recorded evaluation. A generated answer implied that Claude Instant 1.2 was the faster of the two, and the judge, Claude 3.5 Sonnet, marked it incorrect for that contradiction. The comparison covers these two older models only and says nothing about current ones.